**Q: Has anyone in Slack's engineering leadership commented on what Anthropic contributed to Slack's AI?**

Ananya Helmich, VP of Software Engineering at Slack, did so in Anthropic's customer case study on the company. Helmich said, "Anthropic has been instrumental as we've built our AI solution," and then singled out the models themselves: "The exceptional quality and high performance of Claude models empower us to build AI-driven solutions that truly make a difference for our customers." The remarks credit both Anthropic as a collaborator during the build and the quality and performance of Claude models as what lets Slack deliver useful AI features.